Routing a request from Claude Opus 5.5 to Claude Haiku 5.5 or Claude Sonnet 5.5 doesn't take it outside the rule on account standing. On each of these models, reasoning that a different account generated can be dropped by the Claude API once that account stops being in good standing, and the model answers without those thinking blocks. Claude Sonnet 5.6, the Claude Fable models, and the Claude Mythos models are subject to this good-standing rule too, as are Claude Opus 5.6 and Claude Opus 5.